Turn-scoped is the label for a short-lived variety of mid-conversation system message on Claude Platform. A mid-conversation system message is a system instruction added partway through a conversation. The turn-scoped kind applies only until the next user message. From then on it remains in the conversation history, yet it renders nothing and costs no input tokens.